**`confirmation required, and this session cannot ask` (Claude Code)**

In Claude Code, `confirmation required, and this session cannot ask` is a reason given for a blocked model switch. It means a PreModelSwitch hook, which decides on requested model changes, answered `ask` without a reason, and the control request that asked for the switch has no way to show the confirmation prompt. A `/model` command in a `-p` run reports the same condition with `(run /model interactively to confirm)` after the reason. Make the switch from an interactive session, or change the hook's decision for that model.